**Q: A new prospect hasn't sent me any statements yet. I figure I have to wait for their documents before starting intake in Claude for Financial Advisors, right?**

You don't have to wait. The `prospect-intake` skill in the Claude for Financial Advisors plugin starts a new prospect's intake with or without their files in hand. A request that names the new prospect and attaches no documents is a normal starting point. That works because Step 1 of the skill searches the connected tools, meaning the firm's systems that the plugin reaches through third-party connectors. If you do already have the prospect's files, the same skill handles that case too.